**`mail.port` and the port 465 error in self-hosted Managed Agents**

`mail.port` holds the port that a self-hosted Claude Managed Agents server uses to reach its mail server. A value of `465` produces a settings error, visible in the server log and in the output of the `check-mail` command:

```
mail.port: 465 is a port for TLS from the first byte
```

Change the value to `587`, and then restart the server.